The debugging skill that Brendan MacLean wrote for working on Skyline with Claude Code is designed to pull Claude out of what he calls "guess and test" mode. It pushes Claude toward root cause analysis before attempting any fix. Skills, an open format for agent expertise, can be triggered manually or automatically, and MacLean gave this one an explicit condition in its description: "ALWAYS load when investigating bugs, failures, or unexpected behavior." Skyline is the MacCoss Lab's open source protein analysis software.